**A pairing session: setting up the Anthropic Java SDK for Google Cloud**

Priya and Tom are preparing a Maven project that will use Claude Models on Google Cloud (Anthropic managed). Their `pom.xml` already holds the SDK's base dependency:

```xml
<dependency>
    <groupId>com.anthropic</groupId>
    <artifactId>anthropic-java</artifactId>
    <version>3.24.0</version>
</dependency>
```

**Tom:** It's Google, so I add `anthropic-java-vertex`, right?

**Priya:** That is a different artifact. For Claude Models on Google Cloud (Anthropic managed) you want `anthropic-java-google-cloud`, which is in beta. Keep `anthropic-java`, put the new one beside it, and give it the same version, 3.24.0.

**Tom:** Done. I can't find `GoogleCredentials` under `com.anthropic`, though.

**Priya:** Its package is `com.google.auth.oauth2`.

**Tom:** I also don't remember what the SDK calls some of its request types. I could write a small reflection program that prints every member.

**Priya:** Don't. You would have to compile and run it, and the first build is slow enough that many environments move it to the background. You end up polling for it to finish. Search the core jar instead:

```
jar tf <anthropic-java-core jar> | grep -i <term>
```

**Tom:** That gives me class names. What about a class's methods?

**Priya:** Hand the full class name to `javap`, for example:

```
javap -classpath <jar> com.anthropic.models.messages.MessageCreateParams
```

Both commands are fast enough for locating names.

**Tom:** And if I still get a method wrong?

**Priya:** Write the real code with the names you found. The compiler reports `cannot find symbol` at the wrong member, and you fix that spot.